**Q: Our Foundry link request is still pending with the account team. Can I ship the code that sends user profile IDs now, assuming it'll just be ignored until the link is live?**

It won't be ignored. On a Claude in Microsoft Foundry deployment hosted on Anthropic, a request carrying the ID of a user profile from your Claude API organization returns a `400` until the link exists. The link in question connects the organization holding your Foundry resource to the one that creates your profiles, so hold the change until your Anthropic account team confirms it.

After confirmation, attribute each request to its end customer by sending the ID in this header:

```
anthropic-user-profile-id: uprof_011CZkZCu8hGbp5mYRQgUmz9
```

Deployments hosted on Azure differ: contact your account team before sending IDs.